**Q: Is running Claude's tool calls in parallel actually faster? Any numbers?**

Yes. When tool calls run one at a time, your user waits for each in turn. When Claude asks for several tools in one Messages API response and your code runs them together, that wait shrinks.

A Claude Academy demo recorded in September 2026 on Claude Sonnet 5 (`claude-sonnet-5`) measured it. A Python script for Meridian, a fictional engineering consultancy, checked whether a job site was ready for fieldwork using three independent lookups: project status, site weather and permit state. The check took 19.9 seconds with one tool call at a time and 10.8 seconds with parallel tool calls. Results may differ on newer models.